**Q: Once my scanner is inside a skills folder, how does it tell what counts as an Agent Skill? Is every Markdown file one?**

Not every Markdown file qualifies. Within each skills directory, the agent looks for subdirectories that contain a file named exactly `SKILL.md`. In this layout, two skills are found:

```
~/.agents/skills/
├── pdf-processing/
│   ├── SKILL.md          ← discovered
│   └── scripts/
│       └── extract.py
├── data-analysis/
│   └── SKILL.md          ← discovered
└── README.md             ← ignored (not a skill directory)
```

The folders `pdf-processing/` and `data-analysis/` each hold a `SKILL.md`, so both are discovered. The loose `~/.agents/skills/README.md` is ignored because it is not a skill directory. Match the filename exactly as `SKILL.md` when you implement Agent Skills discovery.